Intuit QuickBooks in Claude became available on December 8, 2026, in the U.S., on all Claude plans. Some features depend on the user's QuickBooks plan. To get started, a user installs it from the Claude Marketplace and then either connects an existing QuickBooks account or creates a new one.